A backend developer asks Claude, in a Code session in Claude Desktop, to fix a typo in a shared library on the team's Linux server. Claude can't save the change, because the app refuses the edit.

The cause lies in `allowedWorkspaceFolders`, the managed configuration key that lists workspace folders and gives a folder a `mode`. Claude Desktop v18.19841.1 (2026-12-01) changed its effect: the app started refusing changes by Claude's file tools in Code to any folder whose `mode` is `ro`. This holds on a computer, or on a Linux or macOS SSH host, that has Claude Code managed settings. The team's server has them, and the library's folder is marked `ro`.

If Claude is meant to edit that library, the administrator changes the folder's `mode` from `ro` to `rw`. If the folder is meant to stay untouched, `ro` is already doing its job.